City hall's resident-services assistant is meant to reach 23 departmental servers, from parking permits to tree removal, and some of them sit behind a gateway that produces very long addresses. The developer wants to know what fits before writing the definition.

Two limits apply in the MCP connector of Claude Managed Agents, a beta feature for connecting Model Context Protocol (MCP) servers. A single agent can declare up to 20 servers in `mcp_servers`, and each server's `url` can be up to 2,048 characters. The list of 23 is three over, so the developer has to drop some departments or divide them between two agents. An address of 1,900 characters is within bounds, while one of 2,100 is not. Every server kept needs a unique `name` and its own `mcp_toolset` in `tools`. On Amazon Bedrock, AgentCore Gateways replace server URLs.